A data analyst asks Claude in Slack to look at the reporting scripts on GitHub, and Claude answers that it can't find them. She forwards the reply to Kofi, who administers the organization, and asks whether her channel was ever given that code.

The first check in Claude Tag is whether the repository is granted to the channel. Kofi goes to `claude.ai/admin-settings/claude-tag`, opens the **Channels** tab under **Claude's access**, selects the channel, and looks for the repository in the channel's **Claude's access** table.

The repository can appear there in several ways: added on the channel's own page, inherited from its workspace or from the **Slack** page, or held by a bundle (a group of access items) that applies to the channel. If it isn't in the table, the grant is missing, and Kofi needs to grant the repository.